**Q: What goes into a forecast from the law-student plugin's exam-forecast skill, and what appears at the top?**

The skill, in Anthropic's claude-for-legal repository, combines two inputs: its pattern analysis of the professor's past exams and the current syllabus. After the required study-notes header and a title, the forecast template gives three fields:

```markdown
**Past exams analyzed:** [N]
**Sample confidence:** [thin (<3) / moderate (3-5) / strong (6+)]
**Caveats:** [e.g., "one of the past exams was an open-book final; your upcoming is closed-book. Pattern transfer is partial."]
```

These fields tell the student how many exams the forecast rests on, how that sample is rated, and what limits apply. In the example caveat, an open-book past exam transfers only partly to a closed-book final.